The Simple Chat App demo for the Claude Agent SDK (`simple-chatapp` in anthropics/claude-agent-sdk-demos) has two prerequisites. The first is Node.js 18+, meaning version 18 or later. The second is a set of Claude Agent SDK credentials, which the developer supplies by setting the `ANTHROPIC_API_KEY` environment variable. Both should be in place before this React and Express chat demo is run.